Turning off feature-flag fetching in Claude Code can be done under two variable names, and the Claude Code version decides which one fits. When every machine that reads the configuration runs v2.1.319 or later, use `CLAUDE_CODE_DISABLE_FEATURE_FLAGS`. If any of them is on v2.1.318 or earlier, use the older, superseded name instead and set `DISABLE_GROWTHBOOK` to `1`. That older variable remains functional and is available from v2.1.124 onward.